**Q: Our policy has a clause that can only be checked by looking something up in an outside registry. Will the compiler in the Claude Cookbook moderation guide force it into a rule anyway?**

Such a clause is listed as `uncompilable` instead. The policy compiler in "Content policy enforcement with Claude", the stage where Claude turns policy prose into JSON rules, tries three options in order for each clause. First comes an operator on an existing schema field. Second is a derived judged field, a yes/no question answered during extraction. Last is `uncompilable`, for clauses that need external data. The guide's synthetic example is a clause requiring gambling advertisers to hold a valid gaming license, which needs a registry lookup. Clauses in that list are surfaced, not dropped.